A site reliability engineer at a ticketing company is confident she can restore the checkout service. Then a colleague asks how she would do it if an intruder controlled the company's login system.

That question is close to the first step Michael Moore of Anthropic recommends for designing infrastructure for resilience and flexibility, in "Seven security projects for defenders to start now" (December 2026). Choose one critical service and find out how long it takes to rebuild from scratch. The condition is that the rebuild uses neither the production identity provider nor any credential an intruder could hold.

Moore's reasoning is that some attacks will get through, so the goal is to limit how far an intruder can go and how long recovery takes. The engineer can pick checkout, set aside the production identity provider and any such credentials, and time the rebuild.